Lex, an AI-powered writing platform that uses Claude, has a diverse user base that ranges from business professionals to academics to creative writers. According to Anthropic's case study of the company, these users consistently reported three effects: increased confidence, increased productivity and a greater willingness to tackle challenging writing projects.